# Design note: the three things a learner builds in AI Fluency for Scientists

AI Fluency for Scientists (beta) is a structured Claude Academy program of 40 lessons, about 3 hours long, with no completion badge. Learners come away with three working tools, and each one answers a specific problem.

## The workspace

The first is a workspace in which Claude already knows the learner's research. Its purpose is that the scientist stops explaining that research again and again.

## The weekly agent

The second is an agent that finds the new papers in the learner's field and reports on them every week. The reasoning comes from "Learn to work agentically". A chat needs the scientist to direct each step, so the time savings last only as long as the scientist is there. The alternative is to hand over a whole workflow and to know whether its result can be trusted. The same part of the course also produces a tested skill, which carries out a piece of the scientist's work the way the scientist would.

## The benchmark

The third is a benchmark of five tasks that shows whether a new model is better at the learner's work. A personal benchmark is needed because models are released often and their public scores say little about any one scientist's tasks. "Set benchmarks for the progress that matters to you" supplies a repeatable way to measure progress on those tasks, so a verdict on a new model takes minutes. It also asks learners to decide in advance what they will do once a model does improve at the tasks they care about.